# Switching Claude Code plugins on and off from the shell

Claude Code has a pair of shell commands that change whether an installed plugin is active. Both run from a shell or a script, outside a Claude Code session.

`claude plugin disable [plugin] [options]` turns a plugin off and leaves it installed. `claude plugin enable <plugin> [options]` turns a disabled plugin back on.

```bash
claude plugin disable formatter
# Successfully disabled plugin: formatter (scope: project)

claude plugin enable formatter
# Successfully enabled plugin: formatter (scope: project)
```

The comments show the output when stdout or stderr isn't a terminal. In a terminal, Claude Code omits the word `Successfully` from these lines.

## How the scope is chosen

A scope names the settings file that a command writes to. Both commands accept `-s, --scope <scope>` with one of three values: `user`, `project`, or `local`.

Neither example above passes that flag, so Claude Code detects the scope. It looks through the settings files in a fixed order, local first, then project, then user, and stops at the first one that mentions the plugin. The success line reports the result. Here it reads `scope: project`, which means that the local settings didn't mention `formatter` and the project settings did. Because of this detection, `claude plugin enable formatter` re-enables the plugin wherever it is declared.

## Naming the plugin

The plugin argument is normally a plugin `name` or `name@marketplace`. A plugin synced from claude.ai is named with the `@synced` suffix, for enabling and disabling alike. For a synced plugin called `formatter`, the commands are:

```bash
claude plugin disable formatter@synced
claude plugin enable formatter@synced
```